**`document.source` in a deployment's user message**

`initial_events.user_message.content.document.source`, in the `anthropic_beta_deployment` data source of the Anthropic Terraform provider, is the source of a document's data and has four read-only attributes: `base64`, `file`, `text` and `url`. The `file` source holds `file_id`, the ID of a previously uploaded file. The `text` source keeps the plain text content in `data`. The `url` source holds, in `url`, the URL of the document to fetch.

```text
initial_events.user_message.content.document.source.base64
initial_events.user_message.content.document.source.file.file_id
initial_events.user_message.content.document.source.text.data
initial_events.user_message.content.document.source.url.url
```